A meetup organizer wants to repeat a conference demo comparing Claude models on airline tasks, but the evening is short and the benchmark has 50 of them. Which ones did the demo use?

For the sake of time, the Picking the Right Model workshop demo (Code with Claude conference, repository anthropics/cwc-workshops) does not run all 50 airline tasks of Sierra's tau2-bench. It runs a 20-task subset that is difficulty-stratified, meaning it draws from several levels of difficulty. The tasks were ranked by Haiku's baseline pass rate across 3 trials; the Haiku model in the workshop's sweep is `claude-haiku-4-5`. The eval-audit-and-sweep skill's tau2-bench reference says to pass the subset through tau2's `--task-ids` flag, with these IDs:

```
0 1 2 6 8 9 10 11 14 15 16 17 18 19 20 22 31 33 41 42
```